To switch Claude's PR Steward agent on or off with a comment, someone with write access to the repository writes a top-level comment on an open GitHub pull request and puts the command at its start. Several spellings exist. For stopping, the choices include `@claude steward stop`, `@claude unwatch`, `@claude babysit stop` and `@claude watch stop`. For starting, `@claude babysit` and `@claude watch` are alternatives to `@claude steward`.